**Q: In Claude for Legal, what's the difference between the agent that decides whether a privacy assessment is needed and the one that writes it?**

The deciding agent is Privacy Triager. It determines whether a processing activity needs a PIA (Privacy Impact Assessment), needs a mandatory GDPR DPIA (data protection impact assessment), or can proceed. The writing agent is PIA Generator, which generates a Privacy Impact Assessment in house format for a new feature or activity. Both are part of the `privacy-legal` plugin in Anthropic's Claude for Legal repository, and their commands, in that order, are:

```
/privacy-legal:use-case-triage
/privacy-legal:pia-generation
```

The triage outcome and the generated PIA are drafts for attorney review rather than legal conclusions.